**A feature disappears after a required relaunch**

An organization admin at a research lab, Hye-jin, gets three tickets in one morning. Scientists were told to relaunch Claude Desktop, and afterwards Cowork was gone, even though the option she had picked for their home screen was meant to include it.

Claude for Government release 2026.10.21.1 made a breaking change that can explain this. It changed **Claude Desktop home**, a setting on the Config pages, for cases where a setting enforced at a higher level conflicts with the choice. Members on Claude Desktop 1.52386.0 or later could lose Chat, Advanced file analysis or Cowork after a required relaunch.

Hye-jin should compare her **Claude Desktop home** choice with what is enforced above her level, for example by asking the tenant admin, and check whether the affected scientists run version 1.52386.0 or later.